# Reference card: was my plugin version stored? Conflicts and server errors in the Plugins API

This card applies to `POST /v1/organizations/plugins/{plugin_id}/versions` in the Plugins API, which only Claude Enterprise organizations can use. The endpoint uploads a new version, an immutable snapshot of a plugin's files. Four failure responses look alike in a log but call for different handling.

| Response | Meaning | Next step |
| --- | --- | --- |
| `409`, `error_code` absent | The plugin is busy: a different upload, or a change to its served version, has not finished. | Try again shortly. |
| `409 skill_name_taken` | The plugin lives in the library marketplace, and the version introduces a skill whose name an organization skill already has. | Give the skill another name, or remove the organization skill in claude.ai. |
| `503 registration_pending` | The version was stored, but registering it did not finish. | Treat the version as existing, not as lost. |
| A different `5xx` | The outcome is unknown. The version might have been stored. | Establish whether it was stored. |

## Reading the two `409`s

Check for an `error_code` before retrying. Without one, the conflict is about timing. With `skill_name_taken`, it is about naming, and one of the two skills has to change.

## Reading the `5xx` responses

A server error does not prove that nothing was written. `registration_pending` states that the version was stored, and every other `5xx` leaves the question open.

## One step to take beforehand

Settling that open question requires the plugin's `latest_version_id` as it stood before the upload. That field identifies the plugin's newest version. Read it from `GET /v1/organizations/plugins/{plugin_id}`, which accepts the `read:plugins` scope, and save it ahead of each upload.